Automation Anywhere Code is a Claude marketplace plugin for building, running, testing and maintaining Automation Anywhere solutions in a user's Control Room. Its listing says that it includes three supporting items alongside that work: guided onboarding, a build playbook, and a self-improving learnings log. Skills named `onboarding`, `build` and `improve` are among the plugin's listed contents.